Soft delete belongs to a set of five Google Cloud Storage features that must never be turned on for a bucket used as customer-owned storage in Enterprise Frontier Safeguards (beta). The other four are a retention policy, object retention, a default hold and Requester Pays. Enabling any of them changes what the Terraform setup file created, which can lead to lost data or end Anthropic's access to the bucket.